**What stops the orchestration mode example from looping forever?**

*Before I run a multiagent script against the Claude API, I want to know its bounds.*

Constants at the top of Anthropic's single-file Python example bound the work:

```python
MODEL = "claude-opus-5-6"
EFFORT = "xhigh"

REQUEST_TIMEOUT_SECONDS = 600
BASH_TIMEOUT_SECONDS = 60
TOOL_RESULT_MAX_CHARS = 8000
MAX_SUBAGENT_TURNS = 1 if DOC_TEST_MODE else 15
MAX_MAIN_TURNS = 1 if DOC_TEST_MODE else 30
```

In a normal run, with the `DOC_TEST_MODE` testing variable unset, a subagent gets 15 turns and the main loop gets 30. The request timeout is 600 seconds, the bash timeout is 60 seconds, and the tool result limit is 8000 characters. Requests go to `claude-opus-5-6` at `xhigh` effort. Even within these bounds, fan-out to subagents multiplies token usage.